Before sending a pause request to a self-hosted Claude Managed Agents server, work out which credential you can present. If you created the agent or you're an administrator, your single sign-on token qualifies. On a server without single sign-on, or when no token is obtainable, use the server API key instead. Should the server reject that key, look at its single sign-on settings, which are able to refuse it.